**Q: Lots of companies use AI now. What does Anthropic think the front-runners do differently?**

Anthropic's answer, given in its April 30, 2026 article "Building AI agents for the enterprise," is that the enterprises pulling ahead are embedding agentic AI in three places: how employees work, how processes run, and what products are possible. The company also said these enterprises are encoding their institutional knowledge into systems that compound over time. According to Anthropic, the returns they are seeing are difficult for competitors to replicate. The article raises this right after asking whether AI will bring lasting advantages or only incremental gains that plateau within a quarter.